**Post-mortem question. A tainted Anthropic resource with deletion protection on made our apply fail, yet things that depended on it were already gone. How?**

Terraform doesn't tell the Anthropic provider when it forces a replacement, whether through a tainted resource, `-replace` or `replace_triggered_by`. The plan can therefore run without errors even though `deletion_protection`, the argument that blocks destroying or replacing a resource, is on. The failure arrives during the apply instead, and before the apply stops it can destroy resources that depend on the protected one. That matches what you saw.

For any forced replacement, turn protection off first. Set `deletion_protection = false` on the resource and apply that change by itself, since the provider reads the value from state. Force the replacement only after that apply.